**Belt and braces: thinking is off in the API request, and my prompt also says "never think before replying." Harmless?**

No, the extra line works against you. Instructions that tell the model not to think make internal tags, such as `<thinking>`, more likely to show up in the response text while thinking is off. If thinking has to stay off, remove the instruction and leave the job to the request parameter.

The advice covers Claude Opus 5 with `"thinking": {"type": "disabled"}`, and it holds equally for Claude Sonnet 5.5 with `"thinking": {"type": "between_tools"}`, which is that model's way of turning thinking off. Where you are free to turn thinking back on, adaptive thinking at a lower effort level is the first-choice fix for stray tags.